**Slack channel changes that affect a pinned AWS trust policy**

Deleting a Slack channel and creating it again, sharing it with another workspace in your Enterprise Grid, or ending that sharing can leave an AWS trust policy out of date if it lists exact Claude Tag subjects. Recreation always gives the channel a different identifier, while a change in sharing may do so. In either case, edit the policy to carry the new subject. The value that moves is the Claude Tag agent ID, which names Claude's identity in that channel.